Hana builds dashboards for a game studio's support agent. One trace collector shows what the model was asked and what it answered, while another doesn't, and she wonders which setting describes what each collector is sent.

She should look at `items.traces.content_mode` in the `anthropic_beta_telemetry_destinations` data source of the Anthropic Terraform provider. This read-only String describes what the exported spans contain for a given telemetry destination. It has two available values:

- `"metadata_only"`
- `"content"`

For these destinations, content means model prompts and responses, and tool inputs and outputs. Each destination in `items` carries its own `traces` settings, so two destinations in the same organization can report different modes. Hana can match each collector to its entry by `display_name` or `endpoint_url` and then compare the `content_mode` values of the two entries.